**Comparison: inspectable and opaque traffic in OpenShell policy**

NVIDIA OpenShell's v0.1.2 policy advisor guide separates requests that its L7 (application-layer) proxy can inspect from wire protocols that it cannot. GitHub shows both kinds. A failing `git` push follows an L4 or protocol-specific path that is separate from GitHub REST API access, and the guide tells the agent to propose it separately.

| | Inspectable REST traffic | Opaque wire protocols |
|---|---|---|
| Scoping | A rule can name a method and a path | Unbounded by L7 scoping |
| Binaries named in the guide | `/usr/bin/gh` | `/usr/bin/git`, `/usr/lib/git-core/git-remote-http`, `/usr/bin/ssh`, `/usr/bin/nc` |

The gateway's prover, which checks each proposed change, reports `l7_bypass_credentialed` when one of the opaque binaries would reach a host where a sandbox credential is in scope. The reviewer must then decide whether to trust that binary with the credential. A different finding, `credential_reach_expansion`, is reported when a proposal gives a binary credentialed reach to a (host, port) it could not reach before. There the reviewer confirms whether the binary should authenticate to the host at all.

Opaque traffic does not entitle the agent to ask for raw access. The guide forbids proposing `protocol: tcp` or `tls: skip`. A task that requires native TCP or a raw TLS tunnel calls for asking an administrator to add that access explicitly.

The two layers also meet in pending proposals. For a denial that it cannot scope to L7, the sandbox auto-drafts a broad "mechanistic" L4 proposal for the operator. A refined L7 proposal for the same `(host, port, binary)` displaces it by structural overlap. The gateway rejects the draft as "superseded by chunk X", and the agent supplies no `supersedes_chunk_id` and does no extra cleanup.